**Q: What comes back after I register a bucket for Enterprise Frontier Safeguards customer-owned storage? Which parts should my script keep?**

The Admin API returns an External Storage object, Anthropic's record of the bucket. Keep the `id`, because later steps such as activation use it. Here is an example for a Google Cloud bucket in Enterprise Frontier Safeguards (beta):

```json
{
  "type": "external_storage",
  "id": "estrg_01SDCCSbTxrXDpWc1phhtcfK",
  "display_name": "Claude retention",
  "user_profile_id": null,
  "provider_config": {
    "type": "gcp",
    "project_number": "123456789012",
    "bucket_name": "acme-claude-retention",
    "region": "us-east5"
  },
  "status": {
    "type": "pending_configuration"
  },
  "setup_template_version": null,
  "created_at": "2026-10-08T17:00:00Z",
  "updated_at": "2026-10-08T17:00:00Z"
}
```

The `type` is `external_storage`, and `status.type` starts as `pending_configuration`. This example also carries the `display_name` and `provider_config` that were sent, two timestamps, and null values for `user_profile_id` and `setup_template_version`.